Six months is the horizon for three possible changes at a retailer that adopts AI. Marketing teams might produce personalized content for hundreds of customer segments and see conversion rates improve from better-targeted messaging. Category managers might base their buying on AI-powered demand forecasts covering thousands of variables. Customer service might get through peak holiday volumes with no added temporary staff. Anthropic offers these scenarios as its vision of AI-first retail in the Enterprise AI Transformation Guide for Retail.